School timetables are generated by a Python SDK script that gives Claude Sonnet 4.6 a set amount of room to reason about clashes. The line responsible is a thinking budget:

```python
thinking={"type": "enabled", "budget_tokens": 10000}
```

The maintainer wants the same Messages API call on Claude Sonnet 5.6, where that line returns a 400 error. The rewritten call swaps the budget for adaptive thinking, in which the model determines when and how much to think, and adds an effort level in `output_config`:

```python
client.messages.create(
    model="claude-sonnet-5-6",
    max_tokens=16000,
    thinking={"type": "adaptive"},
    output_config={"effort": "medium"},
    messages=[{"role": "user", "content": "..."}],
)
```

The effort value can be `"max"`, `"xhigh"`, `"high"`, `"medium"` or `"low"`. A budget of 10000 does not correspond to any fixed level, so `"medium"` is where testing starts.